An `invalid_request_error` on a Claude API cache warm-up call can come from a setting carried over from production requests. The candidates to check are streaming (`stream: true`), an `output_config.format` value, a `tool_choice` set to `{"type":"any"}` or `{"type":"tool"}`, and extended thinking (`thinking.type: "enabled"`, which only Claude Mythos Preview and Claude 4.6 and earlier models accept). Submitting the call within a Message Batches request fails the same way. Each of these is rejected when paired with `max_tokens: 0`, the value that makes a request a pre-warm.